# Runbook: Rerunning a Memory Bootstrap Job (Python SDK)

**Purpose.** This job loads a formatting guide into a Claude Managed Agents memory store (public beta; a set of text files that persists across sessions) and then starts a session that uses it. `store`, `agent` and `environment` already exist.

**Step 1: load the guide.** Seeding is optional, but it lets the very first session find reference material waiting.

```python
client.beta.memory_stores.memories.create(
    store.id,
    path="/formatting_standards.md",
    content="All reports use GAAP formatting. Dates are ISO-8601...",
)
```

The store ID is the first positional argument, and the new memory lands at `path`.

**If step 1 returns `409`.** A `memory_path_conflict_error` says that the path is taken, which is what a rerun against the same store produces. The error carries `conflicting_memory_id`, the ID of the memory that is already there. Leave that memory alone if its content is still right, or pass the ID to `memories.update` to change it.

**Step 2: start the session.**

```python
session = client.beta.sessions.create(
    agent=agent.id,
    environment_id=environment.id,
    resources=[
        {
            "type": "memory_store",
            "memory_store_id": store.id,
            "access": "read_write",
            "instructions": "User preferences and project context. Check before starting any task.",
        }
    ],
)
```

**Checking the resource entry.** Two of the four keys are mandatory: `type`, whose value is `"memory_store"`, and `memory_store_id`, a `memstore_...` ID. The other two may be dropped. Omitting `access` yields `"read_write"`, and its alternative is `"read_only"`. `instructions` is capped at 4,096 characters.

**Headers.** The SDK sets `agent-memory-2026-07-22` on the step 1 call automatically, and adding `managed-agents-2026-04-01` to it returns a 400. Step 2 is a session call, so it uses `managed-agents-2026-04-01`.